**Which Windows terminal am I in, and which Claude Code installer fits it?**

Look at the start of the prompt before installing Claude Code natively on Windows. If it begins with `PS`, as in `PS C:\Users\YourName>`, the window is PowerShell, and the right command is `irm https://claude.ai/install.ps1 | iex`. A bare `C:\Users\YourName>` means CMD, where the command is `curl -fsSL https://claude.ai/install.cmd -o install.cmd && install.cmd && del install.cmd`. Nothing beyond the command changes with the terminal you pick, and Administrator rights are not required in either one.